**Claude Cowork in the Claude Desktop app: capabilities and boundaries**

Claude Cowork brings Claude Code's agentic capabilities to a visual interface, so a person can hand off a complex, multi-step task without using a terminal. It is available on the paid plans (Pro, Max, Ultra, Team and Enterprise) through the Claude Desktop app on macOS, Windows and Linux, where the app is in beta.

Two of its abilities matter most on large jobs. Cowork lets Claude coordinate parallel workstreams for complex projects, and it delivers professional outputs, such as spreadsheets with working formulas and formatted presentations.

Limits apply whenever Cowork runs code on your computer. The code executes inside an isolated virtual machine. Claude reads and writes files only in the folders that you have connected, so an unconnected folder is out of reach. Network access follows your egress settings, the settings that govern outbound connections.

Linux adds setup requirements of its own, and they apply both to Cowork and to Unified Claude, the experience in which Cowork and chat are one Claude. A Linux machine must have the following resources before either can start:

| Resource | Amount |
|---|---|
| Free disk space for the workspace image | About 25 GB |
| RAM | At least 8 GB |
| Memory that the workspace uses while running | 4 GB |

The 8 GB figure is the minimum for the machine, and the 4 GB figure is what the workspace takes while it is running.